A long-running travel-planning chat on Claude Opus 4.8 trims old material to keep conversations manageable. One shared config enables clearing of earlier reasoning, and requests that omit the `thinking` field fail with a 400 error.

Claude Opus 4.8 has thinking off when that field is absent. In the Claude API, thinking block clearing, configured in `context_management`, returns a 400 error whenever thinking is off. The developer should either apply the clearing only to requests that think, or turn thinking on:

```json
{"thinking": {"type": "adaptive"}}
```

Compaction, which summarizes the conversation, also interacts with thinking. With `compaction`, or with a `compact_20260112` edit, the summary call uses the request's own `thinking` setting and stays within `max_tokens`. If the chat adopts compaction with thinking on, that limit needs room for both the reasoning and the summary.